An IT administrator at a university, Olu, keeps a spreadsheet that matches IDs starting with `tdst_` to descriptions such as "research cluster collector", because he can't remember which span export target is which.

Those IDs belong to telemetry destinations in the Claude API, the OpenTelemetry endpoints that receive an organization's spans, and each one can carry its own label. The `display_name` body parameter of the Update a Telemetry Destination endpoint sets a new human-readable name of 1 to 255 characters:

```bash
curl https://api.anthropic.com/v1/organizations/telemetry_destinations/$DESTINATION_ID \
    -H 'Content-Type: application/json' \
    -H 'anthropic-version: 2026-10-21' \
    -H "Authorization: Bearer $ANTHROPIC_API_KEY" \
    -d '{"display_name": "Research cluster collector"}'
```

To clear a name later, Olu sends `{"display_name": null}`. An empty string falls below the one-character minimum, so `null` is the way to remove it.